Four steps produce a browser agent in Python on the Claude API: create the client, open a provider's driver (the object that operates the browser) in a `with` statement, pass it in `tools`, and iterate over the runner within that block. The Anthropic SDK call that builds the runner is `client.beta.messages.tool_runner`, used here with the beta browser toolset. Neither `example_browser_provider` nor `ExampleBrowser` exists, so substitute a real provider's names.

```python
from anthropic import Anthropic
from example_browser_provider import ExampleBrowser  # placeholder

client = Anthropic()
task = "Go to example.com and summarize the page."

with ExampleBrowser() as browser:
    runner = client.beta.messages.tool_runner(
        model="claude-opus-5-6",
        max_tokens=1024,
        tools=[browser],
        messages=[{"role": "user", "content": task}],
    )
    for message in runner:
        print(message)
```